# How to Write Syntax Validators in Python for a Code Grader

A code grader checks whether model-generated code is syntactically valid. The Claude Academy course "Claude with Google Cloud's Vertex AI" builds one from three Python helper functions, covering JSON, Python and regular expressions. All three share a pattern: call `text.strip()` on the output, try to parse it as the target format, return a perfect score of 10 when parsing succeeds, and return 0 when it fails with an error.

**Step 1: import the modules.**

```python
import ast
import json
import re
```

**Step 2: validate JSON.** Load the text with `json.loads`. Invalid JSON raises `json.JSONDecodeError`.

```python
def validate_json(text):
    try:
        json.loads(text.strip())
        return 10
    except json.JSONDecodeError:
        return 0
```

**Step 3: validate Python.** Parse the text to an abstract syntax tree with `ast.parse`, and catch `SyntaxError`.

```python
def validate_python(text):
    try:
        ast.parse(text.strip())
        return 10
    except SyntaxError:
        return 0
```

**Step 4: validate a regex.** Compile the pattern with `re.compile`, and catch `re.error`.

```python
def validate_regex(text):
    try:
        re.compile(text.strip())
        return 10
    except re.error:
        return 0
```

**Reading the results.** The only possible values are 10 and 0, so there is no partial credit for output that nearly parses. Each function catches the exception that belongs to its own parser:

- JSON uses `json.loads` with `json.JSONDecodeError`.
- Python uses `ast.parse` with `SyntaxError`.
- Regex uses `re.compile` with `re.error`.

A 10 means that the syntax is valid. Whether the code does what the task asked is a separate question that these functions do not answer.